At an environmental consultancy that uses a Claude Team plan, several analysts ask for a way to have Claude pull evidence from peer-reviewed journals. The request lands with the operations lead, who is the organization owner of the Claude account.

The fit is the Scholar Gateway connector by Wiley (Beta), which gives Claude authenticated access to relevant snippets of scientific papers from Wiley content. On Claude Team and Enterprise plans, an organization owner adds it for the team in four steps:

1. Navigate to Admin settings > Connectors.
2. Click "Browse connectors".
3. Click "Scholar Gateway".
4. Click "Add to your team".

The owner should also check the firm's Wiley subscription. Existing subscribers to Wiley journals need an upgrade after a trial period to allow AI access, and new subscribers need to subscribe, subject to a trial period.